**Claude calls are missing from our OpenTelemetry dashboards. What's the setup in Java?**

*We use the Anthropic Java SDK and I expected its requests to show up alongside everything else we trace.*

Check first that your application registers an OpenTelemetry tracer provider, because that registration is the condition for tracing. Once a provider is registered, the Anthropic Java SDK emits a span, OpenTelemetry's record of a single operation, for each request it sends to the Claude API. Getting those spans onto your dashboards is the next piece: they need to be sent on to your observability platform. Anthropic's guide "Set up OpenTelemetry with the Anthropic SDK" covers how to do that.